**I've got an API key from the Claude Console. Can I use it to push plugin versions through the Plugins API?**

No. The Plugins API is available to Claude Enterprise organizations only. It is not available to Claude Platform (Claude Console) organizations, and it is also unavailable to organizations with HIPAA readiness enabled.

In a Claude Enterprise organization without HIPAA readiness enabled, the Create Plugin Version endpoint (`POST /v1/organizations/plugins/{plugin_id}/versions`) accepts one kind of credential: an Admin API key with the `write:plugins` scope. You send that key as a bearer token in the `Authorization` header. In cURL, with the key stored in an environment variable, the header is written this way:

```bash
-H "Authorization: Bearer $ANTHROPIC_API_KEY"
```